Responsibility for a privilege log stays with the attorney, including for entries that an initial review marked as privileged and left unflagged. A ✅, the mark for a confidently privileged entry, comes with no guarantee that the call is correct, because the review is only a first pass. That disclaimer is made by privilege-log-review, a skill that Anthropic publishes in the litigation-legal plugin of its claude-for-legal GitHub repository.